# Case study: one developer tool, three effort levels on Claude Fable 5.2

Consider an editor extension built on the Claude API with three features: a chat panel, helper subagents that each make one well-specified edit, and a mode that refactors a repository unattended. Each feature gets its own effort level, the setting for how much Claude Fable 5.2 thinks and how long its turns take.

The chat panel runs at `medium`, which suits chat, interactive coding and everyday knowledge work. One developer proposed keeping it at `high` and adding a system prompt line telling the model to answer directly without deliberating. The team dropped the idea because, in Anthropic's testing, that kind of instruction didn't stop Claude Fable 5.2 from thinking at `medium` and above.

The helper subagents run at `low`, the level for quick back-and-forth, well-specified tasks and high-volume workloads, of which intelligent and fast subagents are an example. On coding evaluations Claude Fable 5.2 beats past models at `low`, and Anthropic's testing put its scores near those of Claude Fable 5.1 at higher effort.

The refactoring mode runs at `high`, which fits hard coding, research, agentic work and long unattended runs.

Users often plan a refactor in the chat panel and then launch it from the same conversation. The extension therefore plans and iterates at `medium` and raises the level when the unattended part begins. It does this with per-message effort, a beta feature that keeps the prompt cache across the switch and is enabled by this header value:

```text
mid-conversation-output-config-2026-07-01
```

Per-message effort isn't available on every platform, so the team confirmed support on theirs before depending on it.